**The `managed-agents-2026-04-01` beta header**

`managed-agents-2026-04-01` is the beta header required for GitHub access in Claude Managed Agents, the feature for mounting repositories in a session and creating pull requests through the GitHub MCP server. Beta headers give access to experimental features and new model capabilities before those become part of the standard API. GitHub access is in beta on every model.